Kofi is writing a summary report of his logistics company's agents. One column shows how links from custom tools are filtered, and another shows the same for links from search and fetch results. He would like to handle both columns with the same logic.

For a Managed Agents agent on Amazon Bedrock, the `anthropic_beta_bedrock_agent` data source of the Anthropic Terraform provider (public beta) makes that possible. Under `tools.agent_toolset_20260401.configs.web_fetch.url_sources`, the attribute `client_tool_results` covers custom tools' results, and `server_tool_results` covers the results of web_search and web_fetch. Both have the same four read-only nested attributes: `all`, `except`, `none` and `only`.

`all` and `none` have no documented fields of their own, so Kofi's report has nothing further to print for them. `except` and `only` each contain a `tools` list, which his report can read for tool names.